**Q: New to Claude Code telemetry. How can I see whether our hooks are blocking actions, erroring out, or just running slowly?**

Look at `claude_code.hook_execution_complete`. This OpenTelemetry event reports the outcome for the hooks that a `claude_code.hook_execution_start` event counted. It breaks the results into four counts:

* `num_success`: hooks that finished successfully
* `num_blocking`: hooks that returned a blocking decision
* `num_non_blocking_error`: hooks that failed but didn't block
* `num_cancelled`: hooks cancelled before they finished

For speed, `total_duration_ms` gives the wall-clock duration of all the matching hooks together, so it isn't a per-hook timing. Watch `num_non_blocking_error` for hooks that fail without stopping anything, and `num_blocking` for hooks that return a blocking decision.